For student data protection, Anthropic points to a benchmark from the American Federation of Teachers, saying that it built Claude for Teachers, its free product for US K-12 educators, to the privacy standard that the organization set. A statement Anthropic quotes describes the standard as setting out "industry best practices for safety and privacy in K-12 education." It is known as the AFT Gold Standard.